**Our designer wants breakpoints for our MCP App. How wide is the panel that Claude opens beside the conversation?**

Plan for two widths. Claude's side panel, which shows an MCP App view (one rendered instance of your UI) while the conversation stays visible, opens at about half the width of the chat area by default. Its minimum width is about 320 pixels. Users can drag the panel's edge, so the size changes while the view runs. Read the actual size in pixels from `hostContext.containerDimensions`, and lay out again on each `hostcontextchanged` event. The panel appears on the web and in Claude Desktop, but it isn't available in every organization or conversation.